The usage report for a tile retailer's room-measurement agent has an empty column. Its author expected each request body to include a sender label, but the company's model gateway uses its own request format and never sees one.

Nothing is broken. The agent runs on self-hosted Claude Managed Agents, and the label in question is the body field `metadata.user_id`, whose default value is `cma-server`. The server never sends that field to three kinds of destination: Amazon Bedrock, Claude Models on Google Cloud (Google managed), and a model gateway that takes a request format other than the Claude API's.

Setting `inference.metadata.user_id` won't fill the column, because it replaces the label only where the server sends the field. Those places are the Claude API, Microsoft Foundry, and gateways that accept the same requests as the Claude API. On the current gateway, the report needs a different key.